**Q: Joined a Zoom Video SDK web session fine. How does my app know when to show other people's video?**

It learns from events. The Zoom Video SDK for Web is event-driven, so your app must listen for events in order to render participant videos. The Zoom plugin's video-sdk/web skill, in Anthropic's knowledge-work-plugins repository, is emphatic about this: "You MUST listen for events to render participant videos".

It names three key events:

- `peer-video-state-change`
- `user-added`
- `user-removed`

For displaying the video itself, the skill directs you to `attachVideo()` rather than the deprecated `renderVideo()`. The required events are covered in the skill's `examples/event-handling.md`, and `references/events-reference.md` lists all event types.